# How capabilities reach members with custom roles on Claude Enterprise

On a Claude Enterprise plan, role-based permissions let administrators decide which features each team can use. A *capability* is a feature such as web search, Cowork or Claude Code. A *custom role* is a named set of grants assigned to groups, and it governs members whose role is set to "Custom."

Access passes through two gates. The first is the organization setting, found in Organization settings > Capabilities. A feature that is switched off there stays unavailable, because no custom role can grant it. Any feature meant to be controlled group by group must therefore be on for the organization as a whole.

The second gate is the role. Members with the built-in User role inherit whatever the organization has enabled, but members set to "Custom" do not. For them, each capability has to be granted explicitly by a custom role attached to one of their groups, so an enabled feature with no matching grant remains out of their reach.

Grants are made on the role's Capabilities tab. An administrator can enable capabilities one at a time, or pick "All capabilities" or "All generally available" to grant everything at once.

These two gates also explain the recommended order of work. Custom roles should be created first, before any feature is enabled and before any member is migrated, so that the roles are ready to enforce access the moment a feature turns on. Enabling a feature at the organization level requires the Owner role.